Priya is building a dashboard for a sailing club on top of her own weather server. The assistant reads her tool's plain-text forecast well, but her dashboard code has to pull temperatures out of sentences with fragile regular expressions.

A tool in a Model Context Protocol (MCP) server, meaning a function that the model can call, can serve both readers at once. In the TypeScript MCP weather tutorial, each handler returns two forms of the same result. `content` carries text for the model to read. `structuredContent` carries the same data as JSON matching the tool's output schema, which applications use directly.

```typescript
const text = forecast.periods.map(formatPeriod).join("\n---\n");

return { content: [{ type: "text", text }], structuredContent: forecast };
```

Here `forecast` is the object described by the output schema, and `formatPeriod` is a helper that turns one forecast period into text. Priya's dashboard can read the JSON fields and drop the regular expressions.